**From situation to status name for an MCP task**

A request sitting in the queue after receipt is `submitted`, and one being processed is `working`. If it needs more input from the party that requested it, the task is `input_required`. Successful completion with results ready is `completed`, while stopping it beforehand gives `cancelled`. An error in the task lifecycle yields `failed`, and an undeterminable state falls back to `unknown`. These seven statuses make up the Task Status type in SEP-1686 (created 2025-10-20), the historical record of the Model Context Protocol's experimental `2025-11-25` tasks feature.